The engineer who maintains a tutoring app's internal tooling signed in to the `ant` CLI, Anthropic's command-line client for the Claude API, in the ordinary way. He now wants to script some organization housekeeping and assumes that his sign-in already covers it.

It doesn't. An OAuth scope is a permission carried by a login's token, and privileged ones are left out of the default set that `ant auth login` requests. Organization-administration endpoints use the privileged scope `org:admin`, so he has to ask for it explicitly. On `ant` 1.39.0 or later:

```sh
ant auth login --profile admin --admin --base-url https://api.anthropic.com
```

Asking is only half of it. The server grants a privileged scope solely when the user's role really has it, so the flag can't lift someone above their role. He can run `ant auth status` afterwards to see what the active token carries.